A participant in a drug trial calls to say she has missed her period, and in the same week a male participant mentions that his partner is expecting. The study nurse needs to know what each case requires. Section 8.3.9 in Anthropic's clinical trial protocol skill covers both: pregnancies in female participants and in partners of male participants are reported to the sponsor within 24 hours of awareness. The pregnancy report form gives the estimated date of conception, estimated due date and pregnancy test result. Detection relies on testing women of childbearing potential (WOCBP), with a serum β-hCG test at screening and urine pregnancy tests at later visits, and on participants immediately reporting any missed period or suspected pregnancy. Once a pregnancy is confirmed, the study intervention is discontinued immediately and no further doses are given.